Building a dashboard for the machines that run her team's Claude Code tasks, Ines searches the metric names for "environment" and finds nothing. She keeps seeing another word instead and suspects it describes some object that nobody told her about.

It is the same object under a second spelling. In Claude Code self-hosted environments, in public beta on Team and Enterprise plans and off by default, an environment is a named group of runners, the processes that execute cloud sessions on your infrastructure. API fields, token claims, and metric names call the environment `pool`, and the environment ID appears as `pool_id`.

Ines should therefore look for `pool` in the metric names and read any `pool_id` as an environment's ID. Flags are a different matter: the `pool` flag names are deprecated, even though the word remains in fields, claims, and metrics.